**Why the container entrypoint passes nothing to the worker call**

An empty argument list is normal in a per-session container for self-hosted Claude Managed Agents, as this Python line shows:

```python
await EnvironmentWorker(client, workdir="/workspace").handle_item()
```

The values arrive through the environment. Forwarded `ANTHROPIC_*` variables supply the session, work and environment IDs, while `ANTHROPIC_WORK_SECRET` supplies the per-session credential, which should never be logged. `ANTHROPIC_ENVIRONMENT_KEY` stays out of the container; the secret suffices from Python SDK 1.5.0, TypeScript SDK 0.125.0 and Go SDK 1.72.0. Code that prefers to hand over the secret directly uses `work_secret=` in Python, `workSecret` in TypeScript or `WorkSecret` in Go.